**Why does the async tool example change the retry count?**

*I've always left retries alone in the Anthropic Python SDK. The example loop for async tools on the Claude Messages API uses a higher number. What's the default, and why bother changing it?*

By default the SDK retries a failed request 2 times. The example's client allows up to 10.

An async loop often has work in progress, such as a test run that was answered with `status: "running"`. When the example loop ends, its `finally` block stops that work. The extra retries keep a brief API overload from ending the loop while a call is running. Those 10 retries usually take under a minute, or longer if the API says how long to wait. If the last one also fails, the loop ends.